Payroll calendars, payslips and payroll outputs each have tools named for them in Remote's Claude marketplace listing. The calendar has `get_payroll_calendar`, payslips have both `list_employee_payslip_files` and `get_payslip_breakdown`, and payroll outputs have `list_employee_payroll_outputs`. These four make up the payroll tools of Remote MCP, the connector that gives AI tools a connection to the employment infrastructure Remote operates.